**Decision guide: access level and workspace in the Neon connector for Claude**

Two choices shape how someone uses the Neon connector, which lets Claude manage Neon projects: how much access to grant, and where a change should happen.

**Read-only or full access?** This is decided during authorization, when the connector is linked to Claude with OAuth. It helps to look at the range of the project, branch and organization tools before choosing. Some have names about looking things up: `list_projects`, `list_organizations`, `list_branch_computes`, `describe_project`, `describe_branch` and `get_connection_string`. Others have names about adding or removing resources: `create_project`, `create_branch`, `delete_project` and `delete_branch`. Whichever level is selected, the marketplace listing says to always review and authorize actions before execution.

**Where should the work happen?** The connector involves branches in two ways.

- If the task should be kept apart from other work, ask Claude for a copy-on-write branch. The connector creates these for isolated work.
- If the task is a database migration, which is a change to the database's structure, the connector can apply it on a temporary branch first and commit it afterward.

**Is anything still to be set up?** Beyond projects and branches, the connector can provision Auth and the Data API. A user starting a new project might therefore ask Claude to create the project, provision those two services and open a branch, reviewing each action before it runs.